**Running an agent as the main Claude Code session keeps its hooks**

An agent definition used as the main Claude Code session, through the `--agent` flag or the `agent` setting, still triggers the hooks written in its own file, and those run together with whatever hooks `settings.json` defines. The same hooks also fire in the subagent case, where the Agent tool or an @-mention spawns the agent. These are the agent's frontmatter hooks, which Claude Code skips for project-level agents in a folder you haven't trusted.